**A 400 traced to a form-builder's schema**

A survey builder stores a custom `x-order` keyword in its schemas so that fields display in sequence. The developer sends one of those schemas to Claude Opus 5.6 to get survey drafts in that shape, and the request fails with a 400.

The request uses structured outputs, the Claude API feature that holds responses and tool inputs to a schema. On Claude Opus 5.6 and Claude Sonnet 5.6, any keyword that isn't part of JSON Schema returns a 400. A custom `x-order` is one example, and OpenAPI's `nullable` is another.

Such keywords aren't always typed by hand. They can come from Pydantic's `json_schema_extra`, Zod's `.meta()` or an MCP server's schema. The SDKs leave them in place in raw schemas and in strict tools (`strict: true`), so the developer removes `x-order` before sending the request.